A subtitle translator pastes each reply straight into a video's caption track, and every reply must begin with `[FR]`. On Claude Opus 4.5, the developer wrote that tag as a prefill, a final `assistant` message that the model continues. Claude Sonnet 5.6 (`claude-sonnet-5-6`) returns a 400 error for a prefill, so the tag became an instruction in the system prompt, the Messages API request's `system` field.

The two aren't equally strong. A prefill fixes how the response starts, while a system prompt instruction carries no such guarantee. The translator should inspect the text before using it, as in this Python check on the response `message`:

```python
text = next(block.text for block in message.content if block.type == "text")
if not text.startswith("[FR]"):
    flag_for_review(text)
```

`flag_for_review` is the app's own function for replies that open differently.